For an airport-lounge trivia screen, a Go developer has a question as plain text and is unsure how to package it for Claude. She can tell that a model name and a length limit belong in the request too, but not how the pieces nest.

The Claude API Go SDK collects them in `anthropic.MessageNewParams`. A basic request fills three fields: `Model`, `MaxTokens` and `Messages`.

```go
params := anthropic.MessageNewParams{
    Model:     "claude-opus-5-6",
    MaxTokens: 16000,
    Messages: []anthropic.MessageParam{
        anthropic.NewUserMessage(anthropic.NewTextBlock("What is the capital of France?")),
    },
}
```

The question is built from the inside out. `anthropic.NewTextBlock` wraps the text, `anthropic.NewUserMessage` makes that block a user message, and the message goes into a slice of `anthropic.MessageParam`. The id `"claude-opus-5-6"` selects Claude Opus 5.6. She sends the result with `client.Messages.New(context.Background(), params)`.